Choosing a computer use tool version that fits a given Claude model is handled by a default: the app's sidebar starts on the version matching whichever model is selected. Other versions can be chosen there too, because all dated versions of the Anthropic-defined computer use tools are supported. This sidebar belongs to the streamlit app of the Anthropic Computer Use Demo in the anthropics/claude-quickstarts repository.